**The life of a file around an Agent Skill, in four stages**

Agent Skills, folders of instructions, scripts and resources that Claude uses through the code execution tool in the Messages API, often consume one document and produce another. Picture a teacher who has a grade sheet and wants `claude-opus-5-6` to turn it into a slide deck with the `pptx` Skill. The Files API appears at every stage, shown here with the Anthropic Python SDK.

**1. Arrival.** The grade sheet already exists on the teacher's computer. The application uploads it with the Files API, and the Messages API request then refers to it through a container upload block, which gives the Skill an input to work on.

**2. Output.** The Skill creates the deck during code execution, and the response identifies it by a `file_id`.

**3. Inspection.** To show the teacher what was produced, the application asks for metadata. The result exposes `filename` and `size_bytes`, the latter counted in bytes.

```python
client = anthropic.Anthropic()
file_id = "file_011CNha8iCJcU1wXNR6q4V8w"

file_info = client.files.retrieve_metadata(file_id=file_id)
print(f"Filename: {file_info.filename}, Size: {file_info.size_bytes} bytes")
```

**4. Review and removal.** At the end of term, the application loops over `client.files.list()` to display the `filename` and `created_at` of each file, then deletes one the teacher no longer wants.

```python
for file in client.files.list():
    print(f"{file.filename} - {file.created_at}")

client.files.delete(file_id=file_id)
```

Stages three and four take their target as the `file_id` argument, while the list call in this example takes no arguments.